Oliver, a graduate student, has six local Model Context Protocol (MCP) servers set up in his research assistant app. The app's upcoming update will ask for approval before running setup commands, and he plans to spend a weekend removing and re-adding everything in case the old servers stop working.

That effort is unnecessary under SEP-1024, the MCP proposal created on 2025-07-22 that requires consent before one-click local server installation. Its migration path states that MCP servers already installed continue to work normally, and that only new installation flows require the consent mechanisms. Oliver can leave his six servers alone. The next time he adds a local server through a one-click flow in a compliant client, he will get a dialog showing the exact command, its arguments and a warning, with the choice to approve or cancel.